The `wix-stores-audit` skill is part of WiX Stores Sales & CRO - Automations.app, a plugin in the Claude marketplace. It audits an exact Wix Stores page and ranks sales and signup experiments that are backed by evidence. Its description says to use it for product, category, gallery or storefront diagnostics and for scoped review, with one condition attached: Wix Stores has been confirmed.